Enterprise Frontier Safeguards (EFS) includes customer-owned storage, which keeps workspace data in a bucket in your own cloud account. The offering is in beta, and it is available under your agreement with Anthropic. Examples of such an agreement are the Internal use only terms, the Commercial Terms of Service, and the Service Specific Terms.